**Per-team token reports that don't add up**

A university's grant office tracks how many tokens each department's literature reviews consume. For a handful of long reviews the recorded number looks far too small.

These reviews use Resumable Messages (beta, header `resumption-2026-10-08`), with the Claude SDK automatically resuming each paused turn. In the ordinary case, where one model serves the whole turn, `usage` is the total for the turn and can be recorded directly. The exception explains the low figures: if more than one model served the turn, `usage` covers only the last of them. The complete picture is in `usage.iterations`, which covers every model involved. The report should read `usage.iterations` for any turn that changed models along the way.